**Can I rename the secret prefix on a self-hosted Claude Managed Agents server after it's been running a while?**

You can edit it, but the server will stop finding every secret that it wrote under the old value. The `secret_store` section tells the server where to keep vault credential secrets, and its settings should be chosen once. Earlier secrets become unreachable if you:

* Remove the `secret_store` section.
* Change `type`, `prefix`, `region`, `project`, `vault_url`, `mount`, or `namespace`. `mount` and `namespace` are optional settings for HashiCorp Vault.
* Point `address` at a different Vault.

If you already made one of these changes, put the old values back. Restoring them is the only way the server finds those secrets again.